`CLAUDE_CODE_EFFORT_LEVEL`, when exported as `auto` or `unset`, makes Claude Code send no effort level. The two values behave identically. With nothing sent, a model that supports effort uses the API's default level in place of Claude Code's default. Export the variable in your shell, then start `claude` from that shell:

```bash
export CLAUDE_CODE_EFFORT_LEVEL=auto
```

While no level is being sent, neither the session header nor the footer displays one.